**Q: Which self-hosted Managed Agents demo should I read if I want to supply my own tools?**

Read `cloudflare-worker/`, one of the five webhook-started self-hosted sandbox demos for Claude Managed Agents in Anthropic's claude-quickstarts repository. The README for these demos names it as the reference for passing your own tools to the runner. It uses no container. A Durable Object runs the TypeScript `SessionToolRunner` over an in-memory filesystem, and its `bash` is a stub. Keep it distinct from `cloudflare-containers/`, where a Worker starts a Cloudflare Container per session running `ant beta:worker run`.